A property manager types "Also email the tenant" at the moment a background check and a lease-document render both finish. The app's message builder appends items in arrival order, which puts the typed sentence first.

The builder needs one sorting rule. With async tools on the Claude Messages API, slow calls are answered with `status: "running"` and their outputs arrive later as late results, which are `tool_result` blocks carrying the earlier call's `tool_use_id`. As in every `user` message, `tool_result` blocks come before any text.

So the message holds both late results, plus the answer to Claude's `wait` call if one is being held, and then the manager's sentence last. The `tool_result` blocks can be in any order among themselves: the lease result may precede or follow the background check, regardless of which call Claude made first.